Ravi is building an internal styling tool and wants its summary to read like a sentence from a colleague instead of a list of settings.

The playground skill in Anthropic's claude-plugins-official repository shows a prompt output pattern for playgrounds, its single-file HTML explorers that end in a copyable prompt. The function `updatePrompt()` builds a `parts` array and joins it into a sentence:

```javascript
function updatePrompt() {
  const parts = [];

  // Only mention non-default values
  if (state.borderRadius !== DEFAULTS.borderRadius) {
    parts.push(`border-radius of ${state.borderRadius}px`);
  }

  // Use qualitative language alongside numbers
  if (state.shadowBlur > 16) parts.push('a pronounced shadow');
  else if (state.shadowBlur > 0) parts.push('a subtle shadow');

  prompt.textContent = `Update the card to use ${parts.join(', ')}.`;
}
```

Here `state` holds the current values. The border radius appears only when it differs from `DEFAULTS`. Qualitative language sits alongside numbers: a shadow blur above 16 becomes "a pronounced shadow", and a smaller one above 0 becomes "a subtle shadow".